An MCP server is the side of the open standard MCP that exposes a service's capabilities to AI models. A developer who owns a service and wants models to use it might build just this component and write no MCP client at all. That matches common practice, since real-world projects typically implement either an MCP client or an MCP server. In the Claude Academy chatbot project, for example, the server's role is to provide Claude with tools for reading and updating documents.